A systems engineer, Noor, notices long hash values on the lines of one Claude session log and none in another. She wonders whether the hashes prove that a log is complete and untouched.

The log is `audit.jsonl`, which Claude Desktop on third-party (3P) writes for sessions in the Claude tab that run on the device. When the app has a signing key for the session, kept in the `.audit-key` file beside the log, each entry carries a keyed hash (HMAC) linked to the signed entries before it. Otherwise, entries are unsigned, which explains Noor's second file.

The hashes have two limits. The app doesn't check them, and they don't reveal entries removed from the end of the file, so they can't show that a log is complete. To retain an audit trail, she should use the OpenTelemetry export to her own collector.